A helpdesk product stores Claude's saved notes as database rows, so there is no folder to list. When Claude asks what notes exist, the developer has to compose the reply text and wants a format to follow.

Claude Platform's memory tool, available on all Claude 4 and later models, asks for a listing with a `view` command on `/memories`. In Anthropic's example, the application's `tool_result` looks like this:

```json
{
  "type": "tool_result",
  "tool_use_id": "toolu_01C4D5E6F7G8H9I0J1K2L3M4",
  "content": "Here're the files and directories up to 2 levels deep in /memories, excluding hidden items and node_modules:\n4.0K\t/memories\n1.5K\t/memories/customer_service_guidelines.xml\n2.0K\t/memories/refund_policies.xml"
}
```

A header sentence comes first. Each entry then takes one line made of a size, a tab and the path, and `/memories` itself appears as the first entry. Since `/memories` is a prefix that the handler maps onto real storage, the helpdesk handler can build these lines from its rows.